**Q: I heard the clinical-trial-protocol skill never adjusts for multiple testing on primary endpoints. True?**

Only partly. In the clinical-trial-protocol skill from Anthropic's anthropics/healthcare repository, the general approach applies no multiplicity adjustment to the primary endpoint. That changes when a trial has multiple primary endpoints: the protocol must then specify a multiplicity adjustment method or a hierarchical testing order, in which endpoints are tested in a set sequence.

The primary endpoint analysis also comes with sensitivity analyses. The skill lists four of them: a per-protocol analysis, a complete case analysis, alternative missing data methods, and an unadjusted analysis.